**Is the Claude advisor tool ZDR eligible?**

*Since the advisor runs server-side, I assumed its output gets stored somewhere at Anthropic. Does that rule out zero data retention?*

It doesn't. The advisor tool, the Claude API beta feature in which an executor model consults a higher-intelligence advisor model mid-generation, is eligible for zero data retention (ZDR). Although Anthropic runs the advisor on its servers, the advisor model's output is returned in the API response, and nothing is stored server-side after that response. One condition qualifies the eligibility: restrictions apply to Covered Models. Check whether the models you choose are Covered Models before treating a given executor and advisor pairing as unrestricted under ZDR.